**How do I get the wait tool into the tools list in Go and Java? I have the tool type but not the wrapper.**

Both SDKs wrap it in a tool union variant. For async tools on the Claude Messages API, the wait tool is what Claude calls when it can only wait for a running call's result, and your application answers that call.

Go sets the `OfWaitTool20261101` field on the entry in `tools`, with a pointer to the param struct:

```go
{OfWaitTool20261101: &anthropic.WaitTool20261101Param{MaxWaitSeconds: anthropic.Int(600)}}
```

Java passes the built tool to a factory method on `ToolUnion`:

```java
ToolUnion.ofWaitTool20261101(WaitTool20261101.builder().maxWaitSeconds(600L).build())
```

Note the `L` in the Java line: the seconds are given as a long. The API measures no timeout itself, so your code enforces the 600 seconds.